More detail than the Console offers, less complexity than OpenTelemetry: a team with those two requirements for Claude Code reporting has a middle option. The Console's basic Analytics dashboard (`platform.claude.com/spending/claude-code`) shows less, and the OpenTelemetry integration is more complex. Usage metrics aggregated by day, retrievable in code and suitable for building a custom dashboard, come from the Claude Code Analytics API, which is called with Admin API credentials.